**When does a customer's bucket become tied to your organization?**

A platform's customer creates their own Amazon S3 or Google Cloud Storage bucket, and the platform registers it for Enterprise Frontier Safeguards (EFS) on Claude Platform. That bucket becomes bound to the platform's Anthropic organization at one specific point, which is worth keeping in mind before creating the customer's linked workspace. Both storage providers follow the same rule. The binding moment is the bucket's first successful attach.